For everyday work on Claude Platform, where an application needs both quick responses and strong intelligence, one current model offers the best combination of the two. Its rates are $2 per million input tokens and $10 per million output tokens, half the $4 and $20 rates of Claude Opus 5.6. The model is Claude Sonnet 5.6, and its API identifier is `claude-sonnet-5-6`.